**When the OpenSSH client won't start for Claude Desktop**

A device that fails to start its OpenSSH client can still open SSH remote sessions in Claude Desktop, because the app switches clients. The switch covers all connections and lasts until the app is restarted. It happens if no `ssh` program is pinned with `sshClientPath` and the client choice in `sshTransport` is `auto` or unset. The client that connects in this case is the app's built-in SSH client.